**An unreadable `autoModeRules` value**

The `autoModeRules` key in Claude Desktop on 3P holds your organization's rules for the Auto mode safety classifier. If Claude Desktop can't read the value, it turns Auto mode off, and the mode stays off until you correct the value. Examples of unreadable values include one with a misspelled member and one with more than 16,384 characters of JSON.